**A schedule and a process, drawn from a description**

Before a planning meeting, an operations coordinator at a museum needs two visuals. One should show the steps of approving a loaned artwork, and the other should lay out the exhibition schedule over time. Hal can describe both in words but does not want to drag boxes and arrows around for an afternoon.

The Figma MCP server can turn Claude prompts into diagrams in FigJam. The listing for the Figma connector in the Claude marketplace names flow charts and Gantt charts, and says other diagrams are possible too. It calls the feature "Map your flows with diagrams."

Hal adds the Figma connector to Claude and writes one prompt describing the approval steps as a flow chart, then another describing the schedule as a Gantt chart. The resulting diagrams are made in FigJam.